Choosing where to write a file downloaded from a Claude Managed Agents session calls for IDs: a folder named after the session and a file named after the entry's `id`. In TypeScript that produces `session_files/${session.id}/${f.id}`. The value to keep out of the path is `f.filename`, which the beta `client.beta.files.list` call returns with each entry and which is untrusted.

```typescript
// f: listed file entry; buffer: its downloaded contents
fs.mkdirSync(`session_files/${session.id}`, { recursive: true });
const outPath = `session_files/${session.id}/${f.id}`; // id, never f.filename
fs.writeFileSync(outPath, buffer);
```